Error text that says nothing about geography doesn't rule geography out. In a Claude Managed Agents (beta) session with async tools, model requests can fail because the session's inference geography isn't allowed by the workspace, and the resulting message leaves the geography unnamed. The repair has an order: first allow the geography again, then send the session a message. The event to look for is `model_request_failed_error`, though that type also covers model requests that failed for other reasons.